A platform engineer at a game studio hosts his own telemetry collector, and it rejects anonymous traffic. His users already hold a bearer token for model requests, so he wonders whether the collector could check that same token.

Claude Desktop on 3P (third-party deployments) supports this with the `otlpAuthMode` key, labeled "Collector authentication" and available since version 1.30096.1. It takes `none` or `inference-credential`, and the second value sends the user's bearer-token inference credential to the collector:

```json
{
  "otlpAuthMode": "inference-credential"
}
```

Whoever receives that credential can also make model requests as the user, so the setting is only for a collector you operate. The engineer's self-hosted collector qualifies. If the studio later moves to a collector run by someone else, he should switch to `otlpHeadersHelper`, a script that prints collector headers, and give it a credential that can only send telemetry.